On the Claude API, tool search doubles as a caching workaround for agents. It appends tool definitions as Claude finds them and does not swap the existing ones out, so the prefix that is already cached stays valid. This matters because adding or removing tools in the middle of a session invalidates the prompt cache. An agent that must discover tools dynamically can rely on tool search and keep the prefix it has cached.